To trim spending, a Claude Enterprise admin named Ingrid picked a lighter model as the company's starting model for Claude Code. A month later, many developers are still running other models, and she thinks the setting is broken.

What she set is the organization default model (Claude Code v2.1.196 or later), which is a starting point and blocks nothing. Unless an admin turns on the option to override user selection, all of these win over it:

* the `--model` flag and the `ANTHROPIC_MODEL` environment variable
* a `model` value in managed settings or passed through `--settings`
* a `model` value in user, project, or local settings, including one a developer saved with `/model`

Ingrid's real goal is to limit which models members can select. For that she needs organization model restrictions, which disable individual models in the claude.ai admin console, or the `availableModels` allowlist in managed settings.